**Q: I've been doing closes for years, and there's always that one variance nobody can explain that turns up again each month. How does the reconciliation skill in Anthropic's finance plugin treat something like that?**

It classifies it under Category 3, Requires Investigation, the group for items that cannot be immediately explained. Your case is what the skill calls a recurring unexplained difference, meaning the same type of difference appears each period. Three other types share the category: unidentified differences with no obvious cause, disputed items whose amounts are contested between parties, and aged outstanding items that have not cleared within expected timeframes. The prescribed action is to investigate the root cause, document the findings, and escalate if the item remains unresolved.